A shared flag or cached setting can drift over time, and in a Claude API application the result can be silent: a request goes out with no second model to take over if a safety classifier declines it, and nothing reports an error. The way to avoid this gap is to configure refusal fallback per request. Fallback is the retry of a declined request on a different model, and the request is where that setting belongs.